**Does checking the refusal field work with Claude over the OpenAI SDK?**

*My handler branches on the message's refusal field, and there's another branch for audio output. I assumed both would carry over to Claude unchanged.*

Neither branch will ever see data. When an official OpenAI SDK calls Claude through the Claude API's OpenAI SDK compatibility layer, `choices[].message.refusal` is always empty, and so is `choices[].message.audio`. Because the refusal field is empty on every response, its emptiness tells you nothing about a particular reply. Move your logic to fields the layer fully supports, such as `choices[].message.content` and `choices[].finish_reason`.